Trace context headers, which carry tracing information along with a request, can show up on requests from the google-cloud-sdk package in Anthropic's TypeScript SDK after an upgrade. They come from OpenTelemetry's global propagator and were part of the native OpenTelemetry tracing support that release 0.1.0 brought to the client on 2026-10-14. A developer who wants neither the headers nor the SDK's spans can turn tracing off with the client option `openTelemetry: false` or with `ANTHROPIC_OPEN_TELEMETRY=false`.